**Q: We've been pulling `nominated_via_organization_id` from Claude's compliance activity feed to see which org put forward each admin. A colleague says that's outdated. True?**

Your colleague is right. On the `parent_organization_centralized_management_setup_updated` activity in `GET /v1/compliance/activities`, `nominated_via_organization_id` (values like "org_01HX...") is deprecated. Its replacement is `nominated_via_organization_uuid`, the UUID of the organization through which an administrator was proposed. Both fields relate to events whose `action` is `nominee_added`. The UUID field is not set on events recorded before it existed, so older activities need a fallback. In Python, where `activity` is one parsed feed item:

```python
if activity["action"] == "nominee_added":
    via = (activity.get("nominated_via_organization_uuid")
           or activity.get("nominated_via_organization_id"))
```

Either field can be missing or `null`, so `via` may end up empty.